**Q: I'm new to cloud sessions. Is there a way to switch on fast mode for one, or is that a terminal-only thing?**

It works in the cloud too. Typing `/fast` in a Claude Code cloud session toggles fast mode for that session. Two conditions have to be met first. Fast mode must be available on your account, and the Claude Code version in the session's environment must be v2.1.271 or later. Note that the version check concerns the environment where the cloud session runs. If `/fast` isn't doing what you expect, look at those two things: your account's access to fast mode, and whether the environment has at least v2.1.271.